A deputy general counsel keeps each discussion attached to the case it concerns so that nothing gets lost in email. She asks whether Claude can start such a thread, post in it, and remove a post or a whole thread made by mistake.

Her department works in LawVu, a platform for in-house corporate legal teams. The LawVu integration in the Claude marketplace lists four tools for matter conversations:

- `create_matter_conversation`
- `create_matter_conversation_message`
- `delete_matter_conversation`
- `delete_matter_conversation_message`

They form two pairs. One create tool and one delete tool are named for the conversation as a whole, and the other two are named for a single message. LawVu's listing says access is scoped to each user's own permissions and record access in LawVu, so her use of these tools through Claude stays within those limits.